Model strength combined with a reputation for responsible AI led one primary care software company to pick Claude by Anthropic. Its chief executive summed the two up as a "balance of performance plus trust" and called that balance "a decisive factor." The executive was Kyna Fong, CEO and Co-Founder of Elation Health, whose electronic health record and billing platform uses Claude in its Clinical Insights chart summary feature.